**Finding, renaming and skipping between groups in agent view**

Looking for a session by name in Claude Code's agent view starts with Ctrl+F, which uses the `n:` filter. Once a session is selected, Ctrl+R gives it a new name. To hop from one group header to another, use Ctrl+Up or Meta+Up going back and Ctrl+Down or Meta+Down going forward. On Claude Code v2.1.288 and later, these default keys run `agents:find`, `agents:rename`, `agents:previousGroup` and `agents:nextGroup` in the `Agents` context. Agent view itself opens with `claude agents`.